**Connecting Claude Desktop to GitHub without a client ID**

An admin who leaves `clientId` out of the local GitHub connector's entry in `managedMcpServers` still gives users a way in, provided the devices run Claude Desktop 20.10192.0 or later on third-party inference. Each user runs `gh auth login` on the device, then connects the connector and clicks **Connect** at a prompt that names their GitHub account. On GitHub Enterprise Server or a `ghe.com` tenant, the command also needs the host:

```bash
gh auth login --hostname github.example.com
```

The prompt reads **Connect with your GitHub CLI sign-in?**, since this method relies on the user's existing GitHub CLI (`gh`) login.